Marco builds mobile apps, and his team's priorities shift during the week. He keeps them in one file and is tired of restating them each time he asks Claude Code for something.

The UserPromptSubmit hook solves this. It fires when he submits a prompt, before Claude processes it, and whatever its script writes to stdout is added to Claude's context along with the prompt.

```json
{
  "hooks": {
    "UserPromptSubmit": [
      {
        "hooks": [
          {
            "type": "command",
            "command": "cat ./current-sprint-context.md"
          }
        ]
      }
    ]
  }
}
```

Now every submitted prompt arrives with the contents of the sprint context file. Beyond injecting sprint context or project priorities, UserPromptSubmit is used to validate prompts before they reach Claude, to block certain types of requests based on their content, and to add dynamic context such as recent error logs or test results.